**Q: Which files does the siege judge work from when planning a round?**

A: In the math-proof plugin's `/math-proof:siege` skill, the plan brief (the judge's instructions for planning round r) points to these files in the run directory, DIR:

- `problem.md`: the problem.
- `notes.md`: the judge's running notes.
- `summary.md`: the previous round's running summary, absent in round 1.
- `ledger.md`: the claims ledger, absent or empty until something is recorded.
- `index.md`: one line per query, giving its status.
- `round{r-1}_q*.answer.md`: the previous round's results whose index line gives the status "answered". There are none in round 1.
- `extra_q*.answer.md`: answers to extra queries, if any exist.

Queries are the questions the judge sends out to workers each round.